# Questions and answers on early Anthropic Python SDK releases

The answers below cover releases of the Anthropic Python SDK (anthropic-sdk-python) from July 2023 through January 2024.

**When could the SDK first work with Google Vertex?**
Support for Google Vertex was added on 2024-01-23, in version 0.11.0.

**What changed in the release right after Vertex support?**
Two days later, on 2024-01-25, version 0.12.0 made the client follow HTTP redirects by default. An installation of 0.11.0 therefore has Vertex support but predates the redirect default.

**Which release started retrying after a 408?**
Version 0.3.14 did. Released on 2023-10-11, it made the client retry on 408 Request Timeout responses.

**Did that release change anything else about retries?**
Yes. It also handled a `retry-after` header given in a date format. That header is how a server tells a client when to send the request again.

**When did the client get close handlers?**
They were added in version 0.3.7 on 2023-07-29.

**Since when have constants been available on client instances?**
Version 0.3.8, released 2023-08-01, added constants to client instances as well.

**Which version introduced logging?**
The client's logging setup came in version 0.4.0 on 2023-10-13, two days after the retry changes of 0.3.14.

**In what order did these arrive?**
Close handlers (0.3.7) came first, followed by constants on instances (0.3.8), the 408 and `retry-after` handling (0.3.14), the logging setup (0.4.0), Google Vertex support (0.11.0) and redirects followed by default (0.12.0).